The Developer role in the Claude Console has included access to the Cost page since June 23, 2025. Until that date, a user with this role could open the Usage page but was kept out of the Cost page. The Usage page itself was improved a month earlier: on May 22, 2025 it gained minute-level and hour-level granularity, along with 429 error rates.